Claude Code cloud sessions, which run a task in a cloud VM from a fresh clone of your repository, are available on the Pro, Max, Ultra, and Team plans. On Enterprise, access depends on the type of seat. Enterprise users can run cloud sessions if they have premium seats or Chat + Claude Code seats.